**I expected the Jump to bottom button in Claude Code to say Ctrl+End, but on my Mac it talks about clicking or Fn+↓. Is that a bug?**

It's intentional. In Claude Code's fullscreen rendering, a research preview, the `Jump to bottom` button appears while you're scrolled up, and its keyboard hint matches what your keyboard can actually send. `Ctrl+End` doesn't reach Claude Code from a Mac keyboard, so on macOS the hint suggests clicking the button, or using `Fn+↓` to scroll down.

If you want a single keystroke, rebind the `scroll:bottom` action to a chord of your choice. The button then shows your chord as its hint on every platform. On a terminal too narrow for the full label, the hint is shortened.